**I keep getting 400 from `/v1/organizations/spend_limits/effective`. What triggers it?**

In the Claude Enterprise Admin API (public beta), `GET /v1/organizations/spend_limits/effective` returns 400 for bad input or an unmet precondition. The input problems are:

- a malformed `user_ids[]` entry
- more than 100 `user_ids[]` entries
- a `limit` outside 1–1000
- a `page` cursor that is invalid, doesn't match the current `user_ids[]`, or was issued by a different API version

Two causes come from your organization's setup. The message "this endpoint is not supported for this organization type" means you aren't on an Enterprise plan. "overage billing is not enabled for this organization" means usage credit billing is off, which the Primary Owner can enable under Billing settings in Claude. If you changed filters mid-sequence, restart from the first page.